**For Claude-issued assertions, can I build the issuer URL myself by dropping the customer's Claude organization ID into it?**

No. In Enterprise Managed Auth for Claude connectors (Team and Enterprise plans), a Claude-issued identity assertion is a JWT that Claude issues and signs under an issuer URL belonging to the customer's Claude organization. The URL has this form:

```
https://identity.anthropic.com/issuers/<issuer-id>
```

The `<issuer-id>` part is different for each Claude organization, but it isn't the organization's ID, so substituting that ID won't give you the right URL. It also means that there is no single Claude issuer URL shared by all customers. Let the customer's administrators register a trusted issuer for their workspace, which is their tenant in your product, and check the assertion's `iss` against the issuers registered there.